If turn six of a Claude API message thread (beta) adjusts `thinking` or `context_management`, the API refuses it, because the values no longer match the request that created the thread. The same happens with a changed `model`, `tool_choice`, `output_config`, top-level `cache_control`, `skills` in `container`, `anthropic-beta` set, or `mcp_servers` entry. An MCP server's authorization token is exempt. The rejection is a 400 whose message lists the mismatched fields, and its code is `thread_fingerprint_mismatch`. New values need a new thread, created with the full conversation.